One Claude Managed Agents stream mixes several kinds of events, so Go code needs a way to tell them apart. A type switch over `current.AsAny().(type)` does this, matching concrete types such as `BetaManagedAgentsAgentMessageEvent`, `BetaManagedAgentsAgentToolUseEvent`, `BetaManagedAgentsSessionStatusIdleEvent`, `BetaManagedAgentsSessionErrorEvent` and `BetaManagedAgentsSessionStatusTerminatedEvent`. Before the switch, the value returned by `stream.Current()` in the Go SDK's beta API is the union `anthropic.BetaManagedAgentsStreamSessionEventsUnion`.

```go
current := stream.Current()
switch event := current.AsAny().(type) {
case anthropic.BetaManagedAgentsAgentToolUseEvent:
    fmt.Printf("\n[Using tool: %s]\n", event.Name)
case anthropic.BetaManagedAgentsSessionErrorEvent:
    fmt.Printf("\n[Error: %s]\n", event.Error.Message)
}
```